An IT manager at an architecture firm is deciding which outside services staff may link to Claude. To save time, he plans to approve anything carrying a verified label without further thought, treating the label as proof that someone has security-tested the service.

That shortcut rests on a wrong assumption. The Connectors Directory, Claude's catalog of MCP servers (connectors), holds two kinds of entries: verified connectors and community connectors. Verification isn't a security audit, so the label can't stand in for one. What the two kinds share is a set of rules: every connector in the directory, whether verified or community, is subject to the Anthropic Software Directory Policy and the Anthropic Software Directory Terms. Both are published on support.claude.com, where the manager can read what all listed connectors are subject to.